`stack/openshell/docker-compose.yml` and `scripts/ops` hold the Docker Desktop workaround in Anthropic's claude-quickstarts openshell-policy project. The compose file runs the NVIDIA OpenShell gateway with host networking:

```yaml
network_mode: host
```

That places the gateway on the host network of Docker Desktop's Linux VM, where sandbox supervisors on OpenShell 0.1.2 dial it, but where the Mac cannot reach it. The CLI, the prover and the project's agentpolicy tool therefore run in an ops container beside the gateway, through `scripts/ops`.